An engineering director at a software company has let her teams use an AI chat window for some time. Developers now want a coding tool that acts on their own laptops, and she worries that the security team will no longer be able to see what is happening.

Both halves of her worry are topics in Anthropic's on-demand webinar "Enterprise Readiness: A CISO's Guide to Deploying Claude." The session covers how to secure agentic work, meaning work carried out by AI agents, on a user's machine. It also covers how to move from chat to Claude Code without losing visibility.

Anthropic describes the visibility it has in mind as knowing who uses AI, what data it touches, and what agents can do. The webinar, in which Anthropic's Dor Fledel and Belinda Neal walk through a successful rollout, is meant in part for organizations expanding from chat into Claude Code and agentic workflows.